**I ran `openssl x509 -in corp-ca.pem -noout -text` on our intermediate, and its extended key usage doesn't list server authentication. Do I have to reissue right away, before touching Claude Desktop?**

Test first. When the output lacks `CA:TRUE`, or shows an extended key usage without `TLS Web Server Authentication`, the agent (the Claude Code engine that runs sessions) in Claude Desktop 19.28495.1 or later on 3P (third-party inference) can refuse the certificate.

Update one device to that version or later and start sessions on it, since **Test connection** can pass even when sessions fail. If they fail with `INVALID_PURPOSE`, install a reissued certificate everywhere the old one is, both on devices and on your proxy or gateway. Remove the old copies after the new certificate is in place.